One million input tokens plus one million output tokens cost $18 at the base rates of Claude Sonnet 4.6: $3 for the input and $15 for the output. The same volume can be run for $9, with each side cut by 50%. The Claude Platform feature that gives this half-price rate on both input and output is the Batch API.